# Letter to a new teammate: why our Claude API app compacts its history

Welcome aboard. Your first tickets touch conversation history, so here is the background on compaction, the Claude API feature we rely on for long chats and long agent tasks.

When a session grows, Claude writes a summary on the server, and that summary stands in for the older turns. We get two things from this. The session keeps fitting in the context window, and we maintain no summarization code ourselves. There is also a quality reason that applies before any limit is hit: responses degrade as a conversation gets longer, so a small active context is worth having for its own sake.

The API offers two kinds, and both are in beta. Compaction on demand runs when we send a request for it. Compaction at a token threshold runs when input tokens reach a trigger that the developer sets. Anthropic recommends the on-demand kind wherever it is available, and it covers more of the common use cases, so that is what we use.

Two kinds of ticket will land on your desk.

The first says that a later turn needed a detail that the summary left out. On-demand compaction accepts a summarization prompt of our own. Ours takes the place of the default prompt, so write it as a complete set of instructions. A session that already begins with a compaction block (the returned block that carries the summary) can be compacted again when it grows long, so one session may go through several rounds.

The second asks us to get rid of stale tool results or old thinking blocks. That job belongs to a different Claude API feature, context editing, which clears such content by rule. Compaction summarizes older turns instead.